**Case study: classifying three keys from a Claude Admin API listing**

A platform team called `client.organization.api_keys.list()` from the Python SDK, with no `workspace_id`, and sorted the results using three fields. `principal` names the identity that a key acts as, `scope` states where it can work, and `expires_at` tells when it expires.

| Key | `principal` | `scope` | `expires_at` |
| --- | --- | --- | --- |
| A | `{"type": "user_actor", "user_id": "user_..."}` | `{"type": "organization"}` | a set time |
| B | `{"type": "service_account_actor", "service_account_id": "svac_..."}` | `{"type": "workspace", "workspace_id": "wrkspc_..."}` | a set time |
| C | `null` | `{"type": "workspace", "workspace_id": "wrkspc_..."}` | `null` |

**Key A** is a personal key, as `user_actor` shows. Its organization scope lets it work in several workspaces.

**Key B** acts as a service account, a non-human identity whose ID begins with `svac_`. It is limited to the one workspace named in its scope.

**Key C** has two nulls with unrelated meanings. The null `principal` marks it as a workspace key, and the null `expires_at` means that it has no expiration.

Keys B and C have the same kind of scope but different principals, which is why the team read both fields for every key and did not infer one from the other.

Key A was visible only because the call omitted `workspace_id`. A key scoped to the organization is never returned under that filter, whatever ID is supplied. Passing the default workspace's ID does not help, since it yields only keys scoped to the default workspace. The unfiltered list has a boundary too: it contains every Developer API key that the calling credential can list.